**Worked example: three callers, one token refresh**

The Zoom plugin for Claude shows a TypeScript `TokenBroker` class in its meeting, webhook and OAuth orchestration guide. The class caches a Zoom access token and locks refreshes. Its central method is this:

```ts
async getToken(): Promise<string> {
  const now = Date.now();
  if (this.state.accessToken && now < this.state.expiresAt - 60_000) {
    return this.state.accessToken;
  }

  if (!this.state.refreshing) {
    this.state.refreshing = this.refresh();
    this.state.refreshing.finally(() => { this.state.refreshing = undefined; });
  }

  return this.state.refreshing;
}
```

Suppose the cached token has five minutes left. Caller A finds a token and more than 60 seconds of margin, so it gets the cached value.

Later the token has 45 seconds left. Caller B fails the `expiresAt - 60_000` test, sees that `refreshing` is empty, and starts `refresh()`. That private method POSTs to `https://zoom.us/oauth/token` with the query parameters `grant_type=account_credentials` and `account_id`. Its `Authorization: Basic` header carries the base64 encoding of `clientId:clientSecret`.

Caller C arrives while that request is in flight. Because `refreshing` already holds a promise, C starts nothing new and is handed the same promise as B. The shared promise is the refresh lock.

If Zoom's response is OK, the broker stores `access_token` and sets `expiresAt` to the current time plus `expires_in * 1000` milliseconds. If the response is not OK, `refresh()` throws `token_refresh_failed:<status>`. In both outcomes the `.finally()` handler clears `refreshing` once the promise settles.

A caller can also discard a token that the clock still treats as valid. The `invalidate()` method sets `accessToken` to an empty string and `expiresAt` to 0. The `forceRefresh()` method calls `invalidate()` and then `getToken()`, which now cannot return the cached value.